The minimum cacheable prompt length in Claude prompt caching is the per-model token count below which a prompt is processed without caching. When a prompt that gets reused often falls slightly short of it, consider expanding the prompt until it reaches the minimum. Cache reads are much cheaper than uncached input tokens, so the longer version can end up costing less in total.